A study app for university students lets them add lecture notes as PDFs. Its Rust backend has already uploaded a set of notes to Claude Platform and holds the file's ID. The developer tried typing that ID into the question text, and now wants the proper way to attach the notes.

With the Files API in the Anthropic Rust SDK, an uploaded document is attached as a content block, one piece of a message. `DocumentBlockParam::from_file_id(&file.id)` builds that block from the ID. `DocumentBlockParam` and `ContentBlockParam` are both imported from `anthropic::types::messages`.

```rust
use anthropic::types::messages::{ContentBlockParam, DocumentBlockParam};

let question = MessageParam::user([
    DocumentBlockParam::from_file_id(&file.id).into(),
    ContentBlockParam::text("List the key terms in these notes."),
]);
```

The variable `file` is the object returned by `client.files().upload(upload).await?`. The document block names the PDF, and the text block carries the student's request.